**What to settle before building a competitive deck**

Whether a deck needs bull/base/bear scenarios and signposts depends on its purpose: an investment thesis may call for them, and a strategic review leaves them out. Whether it needs market sizing, industry economics and history depends on the audience wanting a full primer or a quick read. The deck may centre on one target company or set several side by side. Companies the user names are used exactly, and otherwise a proposed set gets confirmed. These four questions (investment context, audience and depth, scope, competitor set) come from Anthropic's `competitive-analysis` skill in anthropics/financial-services.